**Every month our AP accruals and intercompany work run late, and my hunch is that both come down to waiting on someone else to confirm something. Does Anthropic's finance plugin agree?**

It does. The close-management skill in Anthropic's finance plugin traces both bottlenecks to waiting for confirmation. Late accounts payable (AP) accruals are caused by waiting for departments to confirm their spend, and the skill's solution is to implement continuous accrual estimation and set cut-off deadlines. Intercompany delays are caused by waiting for the counterparty to confirm, and the skill's fix there is to automate intercompany matching and set stricter deadlines. Each remedy pairs a process change with a deadline.